# Field guide: four names that follow an EFS customer

An engineer on a platform that offers Enterprise Frontier Safeguards (EFS) on Claude Platform meets the same few identifiers repeatedly. All of them relate to the customer's user profile, which is what Anthropic approves for EFS.

**`anthropic-user-profile-id`** is the request header that carries the customer's user profile ID. It goes on every request made for an onboarded customer. Traffic for the platform's own use is the exception: it travels through the platform's internal organization with no user profile ID.

**`msg_...`** is the form of a response's message ID. Whenever a response has one, write it to a log beside the user profile ID used for the request. That pairing can help you trace Safety Cases and Access Transparency records to a customer.

**`access_type`** is set when a user profile is created. For a customer who applies to Anthropic directly, its value is `application`, and you create the profile only when the customer has none. The spelling differs by tool:

| Tool | Name |
| --- | --- |
| Java, PHP | `accessType` |
| C#, Go | `AccessType` |
| CLI | `--access-type` |

A direct applicant who serves Claude to their own customers needs two user profiles.

**`storage`, `cmek` and `human_review_exemption`** are the three features to watch for a customer who applied to Anthropic. You check their statuses by retrieving the user profile with `GET /v1/user_profiles/{id}`. In the Python SDK, the retrieval is:

```python
client = anthropic.Anthropic()

profile = client.user_profiles.retrieve(profile_id)
```

This check continues after onboarding, since EFS may be used for that customer only while all three stay `active`. Moving the customer's traffic is how EFS is ended.